**How batch pricing works on the Claude API**

The Message Batches API processes many Messages requests asynchronously, and it charges all usage at 50 percent of the standard Claude API prices. The discount covers input tokens and output tokens alike. Prices are stated per MTok, which stands for one million tokens: a rate of $5 / MTok means that every million tokens costs $5.

Rates vary by model and by version within a family. At the top of the range among models that are not retired, Claude Fable 5.1 and Claude Fable 5 cost $5 / MTok for batch input and $25 / MTok for batch output. Claude Fable 5.2 is cheaper than both, at $4 / MTok input and $20 / MTok output. The Mythos models mirror these numbers: Claude Mythos 5.2 is priced at $4 and $20, while Claude Mythos 5.1 and Claude Mythos 5 are priced at $5 and $25.

A listed price does not mean that every organization can call the model. Claude Mythos 5.2, Mythos 5.1 and Mythos 5 have limited availability. They are open only to organizations that have been verified through one of Anthropic's verification programs, such as the Cyber Verification Program. An organization that wants access applies to the program that covers its use case.

The Opus family shows the same pattern of newer versions costing less. Batch requests to Claude Opus 5.6 or Claude Opus 5.5 are billed at $2 / MTok input and $10 / MTok output. Claude Opus 5, Opus 4.8, Opus 4.7, Opus 4.6 and Opus 4.5 share a higher rate of $2.50 / MTok input and $12.50 / MTok output.